When an administrator in a Claude Enterprise organization needs to give an RBAC Group a new member programmatically, the request to send is a POST to the group's members path in the Claude API:

```
POST /v1/organizations/rbac_groups/{rbac_group_id}/members
```

That operation is named Add RBAC Group Member. Organizations other than Claude Enterprise ones have no access to it, since the whole RBAC Groups API is limited to Claude Enterprise. Groups with source type `"scim"`, which an identity provider provisions, are an exception: their membership cannot be changed through the API.